A museum has digitized decades of handwritten catalog cards, and the transcribed text needs cleaning and sorting by collection. Nobody is waiting on any single card, the budget is tight, and the developer's loop of one request after another is charged at the standard price.

Work that can finish later suits the Message Batches API, which processes large batches of messages asynchronously at 50 percent of the standard API cost. The developer submits the cards as a batch instead of making live calls.

Three dates help when reading older sample code. The Message Batches API launched in beta on October 8, 2024. It became available without a beta header on December 17, 2024, so the museum's requests don't need one. On December 19, 2024, it gained a delete endpoint, which the developer can call for batches that are no longer needed.